**Four mistaken assumptions about editing a live Linked billing app**

Adding a redirect URI to a live Linked billing app looks minor, yet it sends the app back to Anthropic for review. Linked billing is in the Claude Platform OAuth beta and lets customers link their organizations to an app that bills requests to them. These misreadings lead to poor planning.

**"Clicking Save changes commits the edit."** It opens a dialog box, and nothing is saved yet. That holds for redirect URIs on the **Settings** tab and for the name and homepage on the **Appearance** tab. Should **Prove your domain** appear, work through the named domains singly: add the DNS TXT record, click **Check**, and on **Proven** click **Next domain** or **Continue**. The button that commits is **Save and send**.

**"The edit stays hidden until approval."** The Claude Console applies it on saving, so customers meet it while the status still reads **In review**. The result usually arrives by email, addressed to the person who saved the change.

**"Billing pauses during the review."** Linked customers remain linked, and requests billed to them go through. What narrows is linking: a customer who unlinks gets back in only through a person on the app's **Test users** list. Spend cap changes in that period come under the rules for caps while testing.

**"Every organization goes through this."** An organization that Anthropic invoices for API usage has invoiced billing. Anthropic doesn't review its app at publication, and none of its changes to the live app start a review.